**Session tokens with no account or email claims**

Some session tokens in a Claude Code self-hosted environment (Team and Enterprise plans, public beta) arrive without `act.email`, `ccr:account_id`, `account_email` or `account_uuid`. All four are left out when the organization's service identity, not a person, created the session. Don't infer the creator type from missing claims; check the prefix of the subject, where `user:` signals a user. For the service identity, `act.sub` holds an `agent:` subject.